An implementor deciding how users will find and run server-provided prompt templates in a Model Context Protocol (MCP) client is free to pick any interface pattern, because the protocol mandates no particular way of presenting them. The typical approach is a command that the user starts from the interface, which makes the available prompts easy to discover and invoke. Slash commands are an example of that approach for MCP prompts.